**A batch script wants one finished reply, but the SDK won't send the call**

A nightly report script has no use for incremental output and simply waits for Claude's complete response. Its output limit is set very high to leave room for thinking, and the Claude SDK rejects the call. Requests that might exceed 10 minutes can be refused when they aren't streamed, and a large `max_tokens` is what triggers this. Streaming resolves it, and the SDK's helper for the final message still gives the script a single message.